When an OAuth flow, a data model (ERD), an integration sequence, a system landscape or a role hierarchy in Salesforce needs to be shown visually, the Cirra AI Salesforce Admin plugin has a skill for the job. These architecture diagrams are made with Mermaid, and an ASCII version is the fallback. In the plugin's Claude marketplace listing, the skill appears under the name sf-diagram.